The federation rule is worth rechecking whenever an Idira Secure Workload Access (SWA) workload drops the spiffe-helper token file for a token provider, a function that fetches the JWT-SVID (identity token) from the SWA Agent for the Anthropic SDK. In the file setup, SWA identifies spiffe-helper itself. With a provider, the Workload Identity Federation rule must match the workload's own SPIFFE ID. That ID can differ from spiffe-helper's, and if it does, the rule has to change.